A software vendor sells a meeting-notes product built on Claude and offers its end customers zero data retention (ZDR). A platform engineer has a list of the vendor's cloud accounts and thinks she could get a head start by connecting the small staging account to Anthropic today, leaving the bigger questions for next month.

Even that first step should wait. A company that offers end customers ZDR is expected to contact its Anthropic account team before linking a cloud account in the Verification Portal, and to plan how it will separate eligible traffic before it links anything at all. The condition comes from what the company offers, so it covers every account on her list.

She reaches out to the account team and works out the traffic separation plan. If the ZDR is on Amazon Bedrock, the link also starts from AWS instead of the standard portal steps.